`allowManagedPermissionRulesOnly` is a top-level key in Claude Code managed settings, the configuration that a platform team delivers by MDM or the admin console. When it is `true`, managed settings become the only settings source of permission rules. Claude Code then disregards the allow, ask and deny rules found in an engineer's settings or a project's settings, and it ignores the `--allowedTools` flag. One exception remains: `--disallowedTools` keeps working, since it can only restrict.

```json
{
  "allowManagedPermissionRulesOnly": true
}
```